Epiq Discover, a Claude marketplace listing for the Epiq Discover eDiscovery platform, lists these tools for jobs, productions, searches and coding:

```
get_jobs
manage_job
list_job_templates
create_production
list_productions
manage_saved_searches
list_tags
manage_coding_forms
```

Among them, `get_jobs` is the tool used to poll long-running operations, and `create_production` is a destructive tool that requires human approval.